Dalia is handing her work laptop back to the IT desk and wants her coding assistant's links to outside tools cut first. While she cleans up, Claude Code prints `Couldn't revoke the MCP sign-in for` followed by the name of a service. MCP is the open standard that Claude Code uses to connect to such services.

The message means Claude Code failed to revoke that sign-in, so the remaining work is Dalia's. She goes to the service named in the message and revokes the sign-in there herself.

If several had failed, Claude Code would show the plural form, `Couldn't revoke <N> MCP sign-ins`, with a count in place of `<N>`. The remedy is identical: revoke every one of them by hand, each at the service the message names. Both messages can appear in the Claude Code CLI, the Desktop app and cloud sessions.